Four sign-in methods keep a Claude Code session from sending messages to other sessions under the user's claude.ai login: an API key, an auth token, a profile, and workload identity. This limit on cross-session messaging depends on how the sending session signs in. Claude Code reports it with the text `this session signs in with an API key, an auth token, a profile or workload identity, so it can't send under your claude.ai login`.